At a drone-mapping startup, a junior programmer's terminal coding sessions with Claude Code began failing on Monday, while the production image-captioning service ran as usual. Both relied on keys made by the same senior colleague, who was removed from the Claude Console organization on Friday.

Where each key lived explains the split. The production service uses an ordinary workspace API key, and workspace API keys continue to work when a user is removed. The junior programmer had borrowed a key from the Claude Code workspace. In that workspace, each key is bound to the member who created it and stops working once that member is removed from the organization.

The junior programmer needs a Claude Code workspace key of their own, tied to their own membership. The Admin API can't supply one, because it doesn't create API keys.